"Add a note explaining your reasoning" is one of the system prompt instructions in the customer-support breakout of Anthropic's agent-sdk-workshop repository. It applies when a ticket requires account changes, refunds or engineering work. On ticket T-1050, where a past-due customer asks for a refund that isn't owed, the instruction makes the agent record why it issued no refund. A human reviewer can then verify the decision from the internal note.